**How and from where a trusted device was enrolled**

Two questions about a trusted-device enrollment can be answered from the Claude Compliance API's `GET /v1/compliance/activities` response. The first is which sort of client sent the request: `"web_claude_ai"`, `"web_console"`, `"desktop_app"`, `"ios"`, `"android"`, `"claude_in_slack"` or `"unspecified"`, found in the `platform` field. The second is how the user proved who they were during enrollment: `"session"`, `"oauth"` or `"unspecified"`, found in `enrollment_method`. Both fields belong to activities of type `trusted_device_enrolled`.